**Tuning the requests sent to one model**

Per-model request tuning on a self-hosted Claude Managed Agents server covers three things. The `max_tokens` value of every model call can be chosen, up to the model's output limit. The thinking mode can be `adaptive` or `enabled`. With `enabled`, the server sends a thinking budget measured in tokens. The fields are `max_tokens`, `thinking` and `thinking_budget`, and they belong in the entry for that model ID under the file-only setting `models.settings`.